**Q: How do I stop GKE from auto-upgrading before we've migrated our Claude Managed Agents sandboxes to `v1beta1`?**

Set a GKE maintenance exclusion, which keeps GKE from upgrading the cluster until you are ready. The scope you need depends on the version the cluster runs now:

- On 1.35, "no minor upgrades" is enough.
- On 1.36 from 1.36.3-gke.1767000, "no minor upgrades" is also enough.
- On an earlier 1.36 patch, or on 1.37, you need "no upgrades", which lasts 90 days at most.

The exclusion buys time to move each `cma-sandboxes` Helm release to the `v1beta1` Agent Sandbox API before the cluster reaches GKE 1.37.2-gke.1325000, the version that removes `v1alpha1`.